**Q: Do skills get their own quota in `REVIEW.md`, or do they share the include limits? Mine has long frontmatter, which I assume is free.**

They share the limits, and frontmatter isn't free. In Claude Code's Code Review, a `SKILL.md` included with a line like `@.claude/skills/api-review/SKILL.md` counts as one of the eight files that the root `REVIEW.md` may include, and its size counts toward the combined total that must stay under 150,000 bytes.

Two further limits apply to skills. Each `SKILL.md` must be 30,000 bytes or less, measured with its frontmatter. `REVIEW.md` can also hold no more than eight skill lines, and writing the same line twice uses two of the eight. Skill lines are included only when `REVIEW.md` is read from a protected branch.